**Q: Before I connect Daffy MCP to Claude, let me check my understanding: I sign in the way I always do, and just asking about my balance won't alter my fund?**

That matches what the plugin's Claude marketplace listing says. Daffy MCP runs everything through your existing Daffy account with your normal login, and the listing states, "Read-only questions never change anything." Asking Claude about the balance of your donor-advised fund is a question of that kind. The statement is specifically about read-only questions: the plugin's eight tools also include one named `cancel_donation`, alongside lookup tools such as `get_fund_balance` and `list_donations`.